**Q: New to Claude Code here. I ran `/insights` last week and can't find the report. While I'm asking, where do plans and task lists get saved?**

Everything is under `~/.claude/`. The `/insights` command writes `report.html` and timestamped copies of the report to `usage-data/`, along with the cached per-session analysis data used to build them. The related folders are:

* `plans/`: plan files written during plan mode
* `tasks/`: task lists from the task tools, one directory per list
* `paste-cache/`: the contents of large pastes
* `dev-mods/<session>/`: mods that Claude wrote during the session

All of these are cleaned up automatically once older than `cleanupPeriodDays`. With the 30-day default, last week's report should still be in `usage-data/`.